Blocking all plugin marketplaces hosted under a single GitHub owner does not require listing each repository separately in Claude Code's managed settings. From Claude Code v2.1.223, one `github` entry in `blockedMarketplaces` can use the owner-wildcard form `"owner/*"`. For an owner named `untrusted`, this entry covers all of its marketplace repositories:

```json
{
  "blockedMarketplaces": [
    { "source": "github", "repo": "untrusted/*" }
  ]
}
```